The business-day check in the renewal-tracker skill (commercial-legal plugin, Anthropic's claude-for-legal repository) moves a cancel-by date that does not fall on a business day. A Saturday rolls back to Friday, and so does a Sunday. A holiday in the governing-law jurisdiction rolls back to the prior business day. The instruction reads "Roll BACK, never forward", because moving forward means notice arrives after the window closes.